A controller at a company preparing for sale needs to know which schedules to build for the buyers' document, and which material sits in the body as opposed to the back.

The cim-builder skill in Anthropic's Investment Banking plugin (anthropics/financial-services on GitHub) answers both questions in its structure for a Confidential Information Memorandum (CIM). The Financial Overview, 5-8 pages long, covers:

- a historical income statement for 3-5 years
- revenue analysis by segment, geography and customer type
- an EBITDA bridge and margin analysis
- a balance sheet overview
- a cash flow summary
- capital expenditure history
- working capital analysis
- the management forecast or budget, if included

The Appendix holds detailed financial statements, an anonymized customer list, a product catalog and management bios. His full statements go there, while the balance sheet and cash flow appear in the body as an overview and a summary.